**Task `status` values in the Python Agent SDK**

The `status` field has a wider range on input than on output among the Task tools of the Claude Agent SDK for Python. `TaskUpdate` accepts four values, whereas `TaskGet` and `TaskList` return only three:

```python
# TaskUpdate input
"status": Literal["pending", "in_progress", "completed", "deleted"] | None

# TaskGet and TaskList output
"status": Literal["pending", "in_progress", "completed"]
```

The value `"deleted"` is the difference. These tools are on by default, from Claude Code v2.1.268, only for Claude Opus 4.7, Claude Sonnet 4.6, Claude Haiku 4.5 and earlier models; others must opt in.